**Writing a parser for Claude billing token responses. Which fields are always present?**

For a `billing:attribution` connection in Claude Platform OAuth (beta), the code exchange (`authorization_code` grant) and the refresh (`refresh_token` grant) both return these four:

- `access_token`: the connection's access token.
- `token_type`: `Bearer`.
- `expires_in`: seconds until the access token expires, never above `3600`.
- `scope`: `workspace:inference` every time. It doesn't echo what you requested, so don't compare it with `billing:attribution`.

Make `refresh_token_expires_in` optional. It counts the seconds until the `refresh_token` expires and is left out whenever the response has no `refresh_token`, which itself appears only if the customer approved `offline_access`. Treat `connection_id` as optional as well, because only the `authorization_code` grant returns it.